A volunteer coordinator at an animal shelter is preparing a reminder for the spring fundraiser and notices that some GoHighLevel records have no email address or phone number. She has the correct details for several of these people on paper sign-up sheets.

Contact Manager for GoHighLevel, MakeBox AI's plugin for Claude, includes a skill for this called `fill-empty-fields`. It finds contacts with missing or broken data: no email, phone, name, city or owner. A question such as who has no email or phone is what it is meant for. The skill then fills in values that the person gives, and it does so after approval. For the coordinator, that means asking for the incomplete records, typing in the details from her sheets, and approving the update.